**Q: How big do Claude Code's dynamic workflows get by default, and can I change that? A teammate says the option is missing from their `/config`.**

Claude Code 2.1.219 (July 24, 2026) changed dynamic workflows to default to a medium size guideline, meaning they aim for fewer than 15 agents. The guideline is advisory. To pick another size, or unrestricted, use Dynamic workflow size in `/config`.

That release also added the `workflowSizeGuideline` settings key, which sets the same guideline from any settings file. The `/config` row is hidden while a settings file sets the key, so your teammate should look for `workflowSizeGuideline` in their settings files.